**My single-request summary skipped some lease details**

*The whole contract fit in one Claude API call with room to spare, yet our paralegal found important terms missing from the summary. What else can I try?*

Try meta-summarization: split the contract into chunks, summarize each chunk separately, then merge those summaries into one. People often treat it purely as a fix for size, but it often picks up important details that a single-pass summary left out. Anthropic's sample sublease PDF, summarized with Claude Opus 5.6 in the example code, fits entirely within the context window, so chunking isn't strictly necessary there. It can still be worth running for the extra detail.

The technique moves from optional to essential in two cases: when a document exceeds Claude's context window, and when you summarize multiple related documents together.